The `IMAGE` build argument tells the Dockerfile which verified Claude Enterprise MCP tunnel image to extend with your forward proxy's CA, so the same file builds `tunnel-gateway` and `tunnel-client`. Run only the builds that your inspection choice needs. Replace `linux/amd64` with the platform of your nodes or host and `registry.example.corp` with your registry, and choose a new tag for each build.

```bash
docker build --platform linux/amd64 --build-arg IMAGE=us-docker.pkg.dev/anthropic-public-registry/images/tunnel-client@<client-digest> \
  -t registry.example.corp/tunnel-client:<chart-version>-1 . &&
  docker push registry.example.corp/tunnel-client:<chart-version>-1
```